Montgomery County Food Bank in Texas holds its overhead near 4%, with 96% of donations going directly to programs. Anthropic's case study on the food bank's use of Claude says that lower operating costs let the organization deliver more food while keeping overhead at about that level. The statement follows the case study's report that biweekly driver and warehouse associate overtime fell from 99 hours to 11.